**Worked example: designing one hook and one MCP server**

Suppose a Claude Cowork user's confirmed plugin plan calls for one hook to validate writes and one MCP server to reach an outside service. Anthropic's create-cowork-plugin skill, from the knowledge-work-plugins repository, lays out what Claude should ask and where the results go.

A hook makes something happen automatically on an event, and the skill gives three design questions for it. Which events apply, among PreToolUse, PostToolUse, Stop, SessionStart and others? Should it validate, block, modify or add context? Is it prompt-based, driven by an LLM, or command-based, running a deterministic script? Say the user picks PreToolUse, validation and a script. Claude writes the config to `hooks/hooks.json` and refers to the script through `${CLAUDE_PLUGIN_ROOT}`. Had the logic been complex, the skill's guidance would favor a prompt-based hook.

An MCP server integrates the plugin with an external service. The skill pairs stdio with local servers, SSE with hosted servers that use OAuth, and HTTP with REST APIs, and it has Claude ask which authentication method applies and which tools should be exposed. If the user's server is local, the type is stdio. The config belongs in `.mcp.json` at the plugin root, the local server path uses `${CLAUDE_PLUGIN_ROOT}`, and the README documents any required environment variables.

Both files follow the same path rule: every intra-plugin path reference in hooks and MCP configs uses `${CLAUDE_PLUGIN_ROOT}`, and absolute paths are never hardcoded.

Had the plan included an agent, its file would need a description with `<example>` blocks that show triggering conditions, plus a system prompt in the markdown body.